**`include_default=true` on List Workspaces: finding the Default Workspace ID**

Calling the Claude Admin API's List Workspaces endpoint with `include_default=true` and taking the workspace named `"Default"` yields the Default Workspace's ID. That ID matters when migrating to API version `2026-10-21`. In `2023-06-01`, an API key's `workspace_id` is `null` for default-workspace keys and also for organization-scoped keys. Code that read `null` as "Default Workspace" should now compare the key's `scope.workspace_id` with the ID found this way.